**My manager asked for a one-line summary of each current Claude model so we can assign them to workloads. How would you put it?**

Here are the four current models on the Claude API, by role:

- **Claude Opus 5.6:** the recommended default for most work, complex agentic coding included.
- **Claude Fable 5.2:** the step up for the hardest long-running agentic and research tasks, at 2x Claude Opus 5.6 pricing.
- **Claude Sonnet 5.6:** for tasks that need both speed and intelligence.
- **Claude Haiku 5.5:** for fast, cost-effective tasks.

Add one footnote. Opus 5.6 and Fable 5.2 require 30-day data retention, although some organizations qualify to use them with zero data retention (ZDR). The API returns a 400 error if your configuration doesn't meet the model-specific data retention requirements.